# Questions administrators ask about Claude Code and HIPAA on Claude Enterprise

**Our organization has HIPAA enabled for chat. Does that put a HIPAA configuration on Claude Code?**

No. When HIPAA is enabled for chat only, neither Claude Code nor Cowork has a HIPAA configuration applied. In the answers below, "the HIPAA configuration" means the unified configuration or the earlier (local mode) one, both of which do apply to Claude Code.

**Developers report that the JetBrains extension still works. Is it covered?**

It works, but it isn't covered. The VS Code and JetBrains extensions for Claude Code fall outside (local mode), the term for local sessions in the terminal or Claude Desktop. They continue to function under the HIPAA configuration, but the organization's Business Associate Agreement (BAA) with Anthropic doesn't extend to them.

**Can a developer use a Claude Console API key and still get the configuration?**

No. A Claude Code session that uses a Claude Console API key or federation credentials isn't eligible. The session is part of a Claude Console organization, which operates under its own agreement and settings.

**Is there anything to do before changing a member's seat from Chat to Chat + Claude Code?**

Yes. With the HIPAA configuration applied, ask the member to back up local work first, as with any grant of Claude Code access. After the change, the member's computer can permanently delete work that has been idle for 30 days, or for the cleanup period that's set.